A solo practitioner handles both commercial disputes and an occasional patent matter. She wants to tell the charting tool up front which kind of case she is working on, and she wonders what happens if she forgets.

In Anthropic's litigation-legal plugin (GitHub repository anthropics/claude-for-legal), the `/claim-chart` skill accepts these arguments:

```
[--patent | --civil] [--infringement | --invalidity | --review] [--claim <n>] [--count <name>] [--target <slug>]
```

The first pair picks the mode. `--patent` produces a patent claim chart, with `--infringement`, `--invalidity` and `--review` as its sub-modes, while `--civil` produces a civil element chart. For an invalidity chart she could type:

```
/claim-chart --patent --invalidity
```

If she gives neither `--patent` nor `--civil`, the skill tells Claude to ask her which mode she wants rather than choose one for her.